Guests at a boutique hotel chain text the front desk, and a backend drafts replies with Claude. The monitoring timeline for each message shows the reservation lookup and the outgoing SMS, with an unexplained blank stretch in between where the model call happens.

The Anthropic SDK's OpenTelemetry support fills that stretch. The SDK can emit a span, meaning a record of one operation within a trace, for every request it sends and for every tool use that its tool runner runs. On the hotel's observability platform these spans appear nested inside the application's own traces, so the Claude call sits within the guest message that caused it.

To get there, the team upgrades to the latest Anthropic SDK, registers a tracer provider (the OpenTelemetry object that creates spans) before the first call to be traced, and points an OTLP exporter at the platform. The feature is stable.